**Reference card: Claude Opus 4.8 as the Models API reports it**

The Claude Models API describes a model in one record. This card covers the raw HTTP request for Claude Opus 4.8 and the values that come back.

*Request.* The URL is `https://api.anthropic.com/v1/models/claude-opus-4-8`, and two headers go with it.

| Header | Value |
|---|---|
| `x-api-key` | the API key, for example from `$ANTHROPIC_API_KEY` |
| `anthropic-version` | `2026-10-21` |

*Token limits.* Two integer fields give the sizes. In the Python SDK they appear as attributes of the object returned by `client.models.retrieve("claude-opus-4-8")`.

| Field | Meaning | Claude Opus 4.8 |
|---|---|---|
| `max_input_tokens` | context window | 1000000 |
| `max_tokens` | maximum output | 128000 |

The shorter name, `max_tokens`, refers to output and is not the context window.

*Feature flags.* Each path below sits under `capabilities` and ends in a `supported` value.

| Path under `capabilities` | Meaning | Claude Opus 4.8 |
|---|---|---|
| `image_input.supported` | vision | `true` |
| `structured_outputs.supported` | structured outputs | `true` |
| `thinking.supported` | thinking in general | `true` |
| `thinking.types.adaptive.supported` | adaptive thinking | `true` |
| `thinking.types.enabled.supported` | the `enabled` thinking type | `false` |

*Reading notes.* Vision and structured outputs have independent entries. An application that sends an image and also wants structured outputs checks two flags, and Claude Opus 4.8 passes both. The three thinking rows belong together: Claude Opus 4.8 supports thinking through the adaptive type, while the `enabled` type is reported as unsupported.